Using Claude and Using Claude Code are the two choices shown after picking + menu > Design system > New design system in Claude's message box. Using Claude opens an empty design system beside a new conversation, where a person can upload brand files, pull from connected tools or describe the brand. Using Claude Code suits a design system that already exists in a code repository, and Claude Code reads the repo's tokens and components. Design systems are in beta on Pro, Max, Ultra, Team and Enterprise plans, not Free.